`"managed_policy"` and `"permission_rule"` are two `category` values of `claude_code.safety_event`, an OpenTelemetry event that only Claude Code v2.1.307 through v2.1.311 send. `"managed_policy"` reports a deny or ask rule from managed settings. `"permission_rule"` reports a deny or ask permission rule defined outside managed settings. For both, `rule_source` names the settings source of the rule. This excerpt shows a managed-settings deny rule refusing a Bash command:

```json
{
  "event.name": "safety_event",
  "category": "managed_policy",
  "decision": "reject",
  "rule_source": "policySettings",
  "tool_name": "Bash"
}
```

Claude Code v2.1.312 and later don't send the event, and no setting turns it on.